# Choosing how to drive the tool runner in the Anthropic TypeScript SDK

The beta method `anthropic.beta.messages.toolRunner()` automatically invokes runnable tools, which you create with the SDK's tool helpers using Zod, JSON Schema or Standard Schema validation. The choices below concern how much control you keep over the loop.

**You need to inspect or steer intermediate messages.** Keep the returned `BetaToolRunner`, loop with `for await (const message of runner)`, and get the final result afterwards with `await runner`.

**You want to see a reply before its tools act.** Stay with the default timing, in which the runner starts a reply's tools only after your loop body for that reply ends.

**You want tools to start while the reply is still arriving.** Set both `stream: true` and `runToolsEagerly: true`. Each tool then begins once the model finishes writing its call. This suits calls that are safe to repeat. A tool that has started always runs to the end, even when the reply is cut short or you replace the history; the model then never receives the result and may request the same call again. Defer any call that isn't safe to run twice with `runner.deferToolCall()`.

**Your tools include a toolset.** Eager mode starts a toolset's call early only when that toolset's earlier calls have ended. In other cases the call waits for the reply. Its `confirm` is asked before each call runs, as usual.

**Your client uses `betaAutoResumeMiddleware`.** This beta middleware resumes turns that stop early, bounded by `maxResumes`, `shouldResume` or both, and returns the turn as it is at a limit. Expect the tool runner to stop at a turn that reaches those limits. A message thread resumes within the same ones.